**Delete a Credential (Claude API, beta)**

Delete a Credential is a beta endpoint of the Claude API. It removes one credential from the vault that contains it. The request uses the HTTP `DELETE` method on a path that names the vault first and the credential second:

```
DELETE /v1/vaults/{vault_id}/credentials/{credential_id}
```

A successful call answers with a confirmation object that carries the ID of the credential that was deleted.